Getting from an idea for an agent to sessions created by a program can start without code. Visual configuration comes first and a trial conversation follows on the same page. Code enters last, once the agent works as expected: two values, the agent ID and the environment ID, are copied out and referenced whenever the program creates sessions. This is how a Claude Managed Agents (beta) agent is built in the Claude Console, using its agent builder and inline session runner.